Lucille has logged in to all her patient portals and is eager to ask Claude about her cholesterol numbers before her bookkeeping clients call. She isn't sure whether to start right away or keep watching the screen.

With the HealthEx connector, offered to Claude Pro, Max, and Ultra users in the United States, there is a short wait. After she reviews her provider list and clicks Access Records, HealthEx retrieves the records in the background and prepares them for use in Claude. That can take anywhere from 10-30 minutes, depending on the types and size of the records.

Her last action is clicking Finish and Return to Claude. An email notifies her as soon as the records are connected to Claude, and she can begin her first conversation then.